**Planning a deployment: where can I actually run server-side fallback?**

On two platforms, and it is in beta on both:

- Claude API
- Claude Models on Google Cloud (Anthropic managed)

Server-side fallback is the Claude Platform feature that retries a refused request on another model within the same API call and returns one response. Its beta header is `server-side-fallback-2026-07-01`. Note the qualifier on the second entry: the supported Google Cloud offering is the Anthropic managed one. Your model also has to support the feature. The ten that do are `claude-opus-5`, `claude-opus-5-5`, `claude-opus-5-6`, `claude-sonnet-5-5`, `claude-sonnet-5-6`, `claude-fable-5`, `claude-fable-5-1`, `claude-fable-5-2`, `claude-mythos-5-1` and `claude-mythos-5-2`.